Vibe AI, a plugin for Claude, supports four tasks on a user's meeting record, as its listing describes them. Users can search transcripts across meetings. They can get the summary and the outline for any meeting. They can find action items along with the person who owns each one. They can also look up memos that they captured on the go.